An operations lead at a theater company is preparing a batch of Slack channels for Claude, and one of them, left over from last season's production, keeps coming back as not found. She can see the channel's name in her notes, so the error puzzles her.

The answer lies in a check that the Claude Tag Set Up Slack Channel endpoint (`POST /v1/organizations/claude_tag/slack_channels`, in beta) runs first. Before a channel is set up, Claude's Slack app confirms three things with Slack: the channel is in the workspace, it is not archived, and it is visible to the app. A channel that fails this confirmation returns 404. She should therefore work through those three conditions for the old production channel, checking whether it belongs to the workspace she intended, whether it was archived when the season closed, and whether Claude's Slack app can see it.